**Q: Checking my init code for the Zoom Video SDK on Linux: raw data memory mode should be heap, for screen share as well as video, right?**

Yes. The Linux Video SDK guide in the Zoom plugin, from Anthropic's knowledge-work-plugins repository, marks this point as critical: YUV frames, the uncompressed video the SDK delivers, can be large, so you should use heap mode and manage memory carefully. Its summary puts the rule as "Always use Heap". The mode is chosen at initialization, and the example sets one field for video raw data and another for share raw data, which uses the same YUV420 format as video:

```cpp
// Initialize with heap mode
init_params.videoRawDataMemoryMode = ZoomVideoSDKRawDataMemoryModeHeap;
init_params.shareRawDataMemoryMode = ZoomVideoSDKRawDataMemoryModeHeap;
```